Anthropic's `pptx` skill in the anthropics/skills repository asks Claude to keep a PowerPoint deck consistent from slide to slide. Content slides with a title at the top must place it at the same position, in the same font, size and alignment; a different slide type, such as a section divider with the title mid-slide, can differ. Axis and data labels use one color, font and size on every chart, varying only where a chart needs it: a second axis, a highlighted series, or a label sitting on a dark bar.